No type switch is required to pull text out of events from the Claude API Go SDK's beta streaming tool runner, the helper that builds messages and runs tool calls. One field carries text on text delta events and stays empty on all others, so it can be printed or appended unconditionally. That field is `event.Delta.Text`. The snippet prints each piece and also keeps a running copy.

```go
transcript := ""
for events, err := range runner.AllStreaming(ctx) {
    if err != nil { log.Fatal(err) }
    for event, err := range events {
        if err != nil { log.Fatal(err) }
        fmt.Print(event.Delta.Text)
        transcript += event.Delta.Text
    }
}
```